**Planning memo: experiments for a coding agent on Claude Fable 5.1**

Caching, token hygiene and batching are finished for this Claude API workload, which leaves the model itself. The experiments below run in order, and each is scored on pass rate and cost per completed task using our own traffic. Per-token price lists will not be used to rank candidates because they do not predict the result.

**Experiment 1: move up to Claude Fable 5.2.** A workload that trails the current model in its tier by a generation or two should test an upgrade ahead of any step-down. In Anthropic's published runs, the new model at a lower effort setting was often the cheapest upgrade. We do not assume a saving. Claude Fable 5.2 at default effort cost more per solved task than Claude Fable 5.1 on a coding benchmark, and on one research benchmark it was cheaper per task with a lower score. The schedule treats this as a migration: fix the breaking changes, audit the prompts again, and sweep effort (run the eval at each effort level) beginning at the new model's default.

**Experiment 2: keep larger models in the comparison at reduced effort.** On one Anthropic coding subset, a model priced at twice the tokens of the tier below matched that tier's default-effort result while running at `low`, for about 7% more per solved task.

**Experiment 3: step down.** We sweep effort on whichever model we are running. A drop of one tier is allowed only if `low` passes the eval. Effort then resets to the new tier's own default, since defaults and supported ranges differ by model, and the sweep continues downward a notch at a time. A tier with no `effort` support gets one evaluation at its single default. If no cheaper tier remains, we report the lever as exhausted.